An agent object in Claude Managed Agents is the reusable definition that holds an agent's model, system prompt and tools. It is immutable per version. An update that changes the agent, such as a rewritten system prompt, creates a new version and leaves the existing version as it was. In the Java SDK the agent is managed through the beta namespace, `client.beta().agents()`, and its version is read with `agent.version()`.